**Rules for teammates touching a cached agent**

*I'm writing contributor guidelines for our Claude API agent and want a short list of "careful, this may cost us the prompt cache" changes. What belongs on it?*

List four. Moving to another model can restart the cache, and so can altering the tools, changing a request setting, or editing any content that has already been sent. The positive rule for contributors has two halves: hold the configuration steady for the length of a conversation, and keep history append-only, so new material goes at the end and earlier material stays untouched. For changes that must happen mid-conversation, use append-only forms such as a mid-conversation system message or per-message effort.